A security-scanning product runs a full port sweep as one shell command that needs twelve minutes. The developer figures that letting the agent work in the background removes the clock.

Async tools in Claude Managed Agents (beta, header `managed-agents-2026-04-01`) move tool calls into scripts, but each call keeps its time limit:

| Call | Limit |
| --- | --- |
| `bash` | About 5 minutes |
| MCP tool | About 4 minutes |
| MCP tool whose server keeps streaming its response | About 5 minutes |

Async tools change the value of just one limit: the time limit for a call that becomes an MCP Task. The twelve-minute sweep doesn't fit in a single `bash` call, so have the script split it into several calls, each covering a range of ports that finishes in under about 5 minutes.